A technical writer pastes a long product manual into an AI model. Somewhere near the center is a line saying that all measurements must be given in metric units. She suspects that the line is being overlooked and wants evidence.

Claude Academy's AI Capabilities and Limitations course calls this risk "lost in the middle": an AI model may miss an important instruction buried in the middle of a long document. The course's Working Memory lesson offers a test. First, leave the instruction where it is buried and ask a question whose correct answer depends on it, such as the length of a part. Check whether the model caught the instruction. Next, move the instruction to the very top of the document and ask again. Comparing the two answers shows the writer whether position made a difference for her material.